Per-message effort covers one specific case in adaptive thinking, the Claude Platform feature where Claude determines whether and how long to reason: the conversation is cached, and the appropriate depth of thinking shifts somewhere along the way. Effort is the main control over how often and how deeply Claude thinks, and per-message effort is the feature to use when that depth has to change mid-conversation.